After rerunning a script that fetches plugin zips, a developer at a toy company sees odd entries in the team's event viewer: repeats for employees' own plugins, all IDs and no names, and nothing for company plugins.

Downloading a member-owned plugin's archive through the Plugins API can produce a `claude_plugin_archive_accessed` event on the Compliance API Activity Feed, and each repeated download can add another. The event identifies the key (as `api_actor`), the plugin and its marketplace, the version and the owning member by ID, with no names. Downloads of organization-owned plugins' archives are not recorded.

The feed is not a complete download log, because the API returns the files even if nothing is recorded. A script that needs a full list should keep its own.

The Plugins API needs an Enterprise Admin API key and serves Claude Enterprise organizations, not Claude Console ones or those with HIPAA readiness enabled.